Tomás, a junior UX researcher, is about to hand Claude a quarter's worth of customer comments and has typed only "summarize this." He wants something his team can act on.

For user feedback analysis in Claude, a good prompt states two things: which sources to analyze and which questions to answer. Tomás rewrites his request:

```
I'm uploading our NPS survey responses (CSV) and notes from our
user interviews (PDFs). Read everything and tell me:
- What issues keep showing up across different feedback sources?
- When people ask for different things, are they pointing to the
  same underlying need?
- Which complaints seem most urgent based on how users describe them?
- What's worth prioritizing vs what's noise?
```

With the sources named and the questions spelled out, Claude reads all the data at once and identifies themes across the comments.